**Reading through a long plugin usage report**

Plugin usage results arrive 100 at a time unless a different page size is requested, with 1 as the smallest and 1000 as the largest. To continue past one batch, take the `next_page` value from the response and send it back on the following request as an opaque cursor. On the beta Claude API endpoint `GET /v1/organizations/analytics/plugins`, the page size goes in `limit` and the cursor goes in `page`:

```
?limit=1000&page={next_page}
```